**A 15-minute delay in both directions**

About 15 minutes separate a change to cross-organization key access from its effect on Claude Code cloud sessions. When access is being granted, which isn't recommended, wait out the delay and then begin a new session. When access is being withdrawn, any session that starts or resumes inside the window can continue with other organizations' keys until it stops. The delay belongs to the claude.ai organization setting named **Allow API keys and sign-ins from any organization**.